An account manager preparing for a customer call has to check four places: the CRM record, a warehouse table, a shared drive and last week's chat thread. At Cyera, Joe Tustin, Principal Technologist for Applied AI, described Claude as what pulls those together. "Claude is now the aggregator," he said. In his account, Claude knows everything about him as an employee and is connected to the Snowflake tables and Salesforce data Cyera already has, all the Google Drive files, all the Slack conversations, and everything else. Tustin's reasoning was that having Claude as the central force between these systems, along with the context of how people work, makes it much more powerful.